**Q: What happens in `/privacy-legal:dpa-review` if I'm a non-lawyer about to sign and I say no attorney has looked at the agreement?**

You get a one-page brief to bring to an attorney. The `dpa-review` skill, in the privacy-legal plugin of Anthropic's claude-for-legal repository, has Claude generate it when a non-lawyer user has not reviewed the Data Processing Agreement (DPA) with an attorney before signing. The brief covers:

- The counterparty.
- The direction, meaning whether your company is the processor or the controller.
- The terms that deviate from your team's DPA playbook and how they were resolved.
- Any open fallback decisions.
- Three things to ask the attorney before executing.

The skill says not to proceed past the signing gate without an explicit yes.